**Limiting where a self-hosted Claude Code session can send what it reads**

Code or API responses that a session has read can go out to any reachable host, and each host allowed by a Claude Tag bundle (a named set of access such as allowed domains) counts as one. Three controls reduce this exposure. Keep the allowed hosts, methods, and paths to what sessions need. Block requests to the Anthropic hosts that are allowed by default, if you choose. For blocking based on content, install a request hook, which can block or answer a request and has limits of its own. These controls apply to the self-hosted Agent Proxy, in public beta.